To watch each span from the Anthropic Go SDK appear on the console, wire up OpenTelemetry in this order: create a pretty-printing exporter, wrap it in a tracer provider, defer the provider's shutdown, register the provider, register the propagator, and construct the client. The console output comes from the `stdouttrace` exporter with its `WithPrettyPrint()` option.

```go
exporter, err := stdouttrace.New(stdouttrace.WithPrettyPrint())
if err != nil {
    panic(err)
}
provider := sdktrace.NewTracerProvider(sdktrace.WithSyncer(exporter))
defer provider.Shutdown(ctx)
otel.SetTracerProvider(provider)
otel.SetTextMapPropagator(propagation.TraceContext{})
client := anthropic.NewClient()
```